After setting up a new laptop, backend developer Sam launches `claude`, types a prompt and gets:

```text
Not logged in · Please run /login
```

Claude Code has no valid credential for this session. The direct fix is to run `/login` and authenticate with a Claude subscription or a Console account.

Sam, however, had expected his API key to be picked up without any sign-in, since he typed it into a terminal earlier that day. For an environment variable to authenticate Claude Code, `ANTHROPIC_API_KEY` must be both set and exported in the shell where `claude` was launched. Sam should confirm both in that particular shell. Running `/status` shows which credential, if any, is currently active.